**I'm about to replace an old Admin API key with a fresh one from the Claude Console. The new key will reach everything the old one did, won't it?**

Don't count on that. When Centralized Management left beta on December 8, 2026, new Admin API keys created in claude.ai or the Claude Console covered one organization only. Admin API keys that already existed kept their access, so your old key was not narrowed by the release, but a replacement from the Console is limited to a single organization.

If your scripts need to work across several organizations under one parent, create the key at admin.claude.com instead. That option requires a parent organization that is enrolled in Centralized Management and includes a Claude Enterprise organization.